Two conditions must both hold before the merchant agent in Anthropic's anthropics/commerce-agents repository names a cause for a change in a metric: the timing must match, and the movement must fall in the segment that the cause would affect. Campaign windows, stockouts or sell-outs, and applied or pending price moves are tested against tool data covering the same dates. Short of both conditions, the agent describes a correlation and says which further read would decide the matter. The rule is in the `performance-insights` skill.